**Decision guide: matching a task to Facebook Ads by Markifact**

Facebook Ads by Markifact is a plugin for Claude. This guide pairs common situations with what the plugin's Claude marketplace listing describes.

**You are new to the plugin.** Onboarding is what the `getting-started` component is meant for, along with guidance on the plugin's workflow. It teaches how to discover marketing operations and run them with the Markifact plugin.

**You are unsure how to choose an account or handle a file.** The same `getting-started` component covers selecting connections and accounts and working with files.

**You want performance numbers.** According to the listing, Markifact's Facebook Ads MCP pulls Ads Manager reports with breakdowns. Facebook Ads reports are also a listed use of the `facebook-ads` component, which works with Facebook Ads (Meta Ads Manager, including Instagram ads) through Markifact.

**You want to review an account.** Account audits, creative fatigue reviews and wasted spend reviews are among the listed uses of `facebook-ads`. Audiences and lead forms appear on that list too.

**You want to build or change something.** The listing says the Facebook Ads MCP builds Facebook and Instagram campaigns, ad sets and ads, and that it manages budgets, bids, audiences and creatives. Expect an approval step here, because the listing states that every change waits for the user's approval.